**Detecting Claude Code plugin dependency problems from a script**

A script can tell a missing or disabled plugin dependency from one at the wrong version by reading each error's `type`. Missing dependencies (the claude.ai `@synced` mismatch among them) and disabled ones are `dependency-unsatisfied`, while an installed version outside the plugin's declared range is `dependency-version-unsatisfied`. Those types sit in the `errorDetails` field, alongside an `errors` field with the message text, on any Claude Code plugin that has problems. Run `claude plugin list --json` in your shell to get this output.